An educator at a US K-12 school who wants help planning lessons or differentiating instruction can use teaching skills built on learning science, and can connect Claude to education partners such as Canva for Education, MagicSchool, and TeachFX. The same plan carries FERPA-aligned protections and features at the Claude Pro level, with Claude Cowork and Claude Code among them. All of this comes with Claude for Teachers, which is open to verified educators only.